**Q: I want artifacts in Claude Desktop on 3P to keep opening, just without sending requests to Claude. Possible?**

Set `artifactsClaudeEnabled` to `false`. This boolean managed-configuration key, "Allow Claude in artifacts," has been available since version 19.9903.0 and decides whether artifacts may ask Claude. When it is off, an artifact still opens, and its requests to Claude fail.

```json
{ "artifactsClaudeEnabled": false }
```

On a device, the key reaches every live artifact (an interactive page saved on the user's computer) and every other artifact whose page asks Claude itself. It does not shut live artifacts down. An administrator who wants to stop them altogether uses `liveArtifactsEnabled` instead.